**Putting a spec next to the work it describes**

Technical writer Lucía drafts specs in Markdown and wants them stored in Linear beside the project they belong to. She also wants to find the larger groupings that tie several projects together.

Linear's project and team documents suit her first need, since their `content` is Markdown. The linear-api skill reference in Anthropic's claude-tag-plugins repository shows the Linear GraphQL API call for creating one, with either a `projectId` or an `issueId`:

```graphql
documentCreate(input: {title, content, projectId | issueId})
```

The `|` means one or the other; Lucía passes `projectId`. Existing documents are read with `documents(filter, first)` or `document(id)`, and managed with `documentUpdate(id, input)` and `documentDelete(id)`.

The larger groupings are called initiatives, Linear's cross-project groupings. She reads them with `initiatives(filter)` or, for a single one, `initiative(id)`.